**`SDKModelRefusalFallbackMessage` and `SDKModelRefusalNoFallbackMessage`**

These two TypeScript Agent SDK message types report that the model ended the stream with a refusal. Both have `type: "system"` and differ in `subtype`.

`SDKModelRefusalFallbackMessage` uses `"model_refusal_fallback"`, requires Agent SDK v0.3.170 or later, and is emitted when the turn is retried on a fallback model. It carries `original_model` and `fallback_model`.

`SDKModelRefusalNoFallbackMessage` uses `"model_refusal_no_fallback"`, requires v0.3.193 or later, and is emitted when no retry runs, for example because no fallback model is configured. It carries `original_model`.

```typescript
if (message.type === "system" && message.subtype === "model_refusal_fallback") {
  console.log(message.original_model, message.fallback_model);
}
```